**Q: My Python code grabs the first item in `message.content` as the answer from `claude-opus-5-6`. Sometimes that item isn't text. Should I read the second item instead?**

Neither position is safe. A Messages API response from `claude-opus-5-6` can open with a `thinking` block followed by the `text` block, but on a simple question the model might skip thinking and return the `text` block alone. Select by `type`. For a multiple-choice prompt, also trim the whitespace and compare the result with the values you allow:

```python
answer = next(
    (block.text.strip() for block in message.content if block.type == "text"), None
)
if answer not in ("A", "B", "C"):
    raise ValueError(f"Unexpected answer: {answer}")
print(answer)
```

Here `message` is the return value of `messages.create`. If the response has no `text` block, `answer` is `None` and the check raises the error.